**Q: When Claude Tag doesn't carry out something I asked for in Slack, how can I tell why? Also, was anything done about reply speed?**

The Claude Code 2.1.268 changelog records improvements to Claude Tag on both points. When an action is blocked, Claude now says which of three things stopped it: a permission check, its own decision to confirm first, or missing access.

For speed, Claude now runs several read-only lookups at the same time instead of one after another. The lookups named are searching Slack, reading a thread and finding people.